"Could not save" is the only message that a veterinary-scheduling company's internal tool shows when a workspace cap fails to update, so staff click again and again. The status code from the Set Workspace Rate Limits endpoint in Claude's Rate Limits API (`POST /v1/organizations/workspaces/{workspace_id}/rate_limits/{rate_limit_id}`) lets the tool name a likely cause.

A 404 error means that the workspace isn't found, or that `rate_limit_id` points to a rate limit group that this workspace can't use. The tool can refresh its IDs from the workspace list endpoint with `include_inherited=true`, which returns the groups that limits can be set for. A 400 error means that the request is invalid or that the workspace is archived, so the message should ask staff to check both. The endpoint requires Admin API credentials and isn't offered on Claude Platform on AWS.